**First time uploading a local file to the Claude API from Go. Full example?**

*I'd like to see the whole thing, including how I get an ID back.*

Open the file, pass it to `client.Files.Upload()` in the Anthropic Go SDK, and read `ID` from the returned metadata:

```go
file, err := os.Open("/path/to/file.json")
if err != nil {
	panic(err)
}
defer file.Close()

fileMetadata, err := client.Files.Upload(context.TODO(), anthropic.FileUploadParams{
	File: anthropic.File(file, "custom-name.json", "application/json"),
})
if err != nil {
	panic(err)
}
fmt.Println(fileMetadata.ID)
```

The `anthropic.File()` wrapper supplies the file name and content type, so this upload is sent as `custom-name.json`. If you pass `file` unwrapped, the SDK uses the file's `Name()` method and sends the part of the path after the last `/`, which is `file.json` here.